No error, no output: a ferry operator's PHP script that follows an agent rewriting timetable notices simply sits there once it asks for live updates. The developer suspects the network, yet creating the session took no time at all.

The cause is the HTTP client. In Claude Managed Agents, a session's event stream (server-sent events) is open-ended. PHP's default PSR-18 client is buffered, so it holds the response instead of handing events over as they arrive, and the call never returns. The PHP SDK therefore needs a streaming transporter, meaning an HTTP client that streams, for `$client->beta->sessions->events->streamStream()`. A Guzzle client does the job:

```php
$streamingClient = new GuzzleHttp\Client(['stream' => true]);
$stream = $client->beta->sessions->events->streamStream(
    $session->id,
    requestOptions: ['transporter' => $streamingClient],
);
```

Guzzle is installed alongside the SDK with `composer require "anthropic-ai/sdk" "guzzlehttp/guzzle"`. Calls that are not streams keep the default client.